Right after setup for Claude Models on Google Cloud (Anthropic managed) finishes, your Anthropic organization already contains a workspace, so you don't have to create one to get a workspace ID. There's exactly one at that point. You can add more in the Claude Console and rename or archive those, but the original is excluded from both actions. That original is called the Default Workspace.